Hooks in Claude Code settings files are subject to a workspace trust rule, and that rule also reaches one command that a user might not think of as a hook. The model check that decides after a turn whether a completion condition holds belongs to the hooks system. Claude Code therefore applies the identical trust rule when deciding whether the `/goal` command is available in a workspace.